How often the Zoom OAuth flow will run, and whether a callback handler exists, decide which development redirect to pick. A real integration, or a flow that will be repeated, calls for `ngrok`. A single authorization code that you are willing to copy by hand calls for plain `localhost`. Quick one-off testing before any callback handler has been written is the only case for `webhook.site`. This advice comes from the OAuth setup guide in the Zoom plugin's zoom-mcp skill.